**Q: I set a channel to `mention_only` through the Claude Tag API, and today it reads `automatic`. We're in read-only mode, so I thought nobody could change it.**

Claude Tag read-only mode doesn't stop this change. The reply mode (`reply_mode`), which controls how Claude takes part in a Slack channel, is also changed by people. A mode that a person chooses in Slack or claude.ai replaces the one stored for the channel, even in Claude Tag read-only mode.

So someone choosing **Respond automatically** would explain the `automatic` you see in place of your `mention_only`. If your automation depends on the mode, read the channel again and don't assume that your last write still holds. The Claude Tag API is in beta for Claude Enterprise organizations only.